"I upgraded yesterday, so where is it?" A data analyst at a solar-panel installer is drafting customer proposals with Claude from a Python notebook. She updated her Claude library to the latest release to get a capability she had been waiting for, and the notebook shows no sign of it.

With the Anthropic Python SDK, this symptom likely means that the Python environment is still using an older version of the `anthropic` package. She can test that directly by running the check inside the notebook, where her code executes:

```python
import anthropic

print(anthropic.__version__)
```

`anthropic.__version__` gives the SDK version being used at runtime. If the printed number is lower than the release she installed, the notebook is loading the older copy, and her next job is getting the new release into that environment.